One year of entirely manual, from-scratch work went into a distributed queuing system at Datadog. According to Sesh Nalla, Datadog's VP of engineering, the hard part was making the interactions between components observable, testable and verifiable, so the team relied on formal modeling and simulation and concentrated extra rigor wherever an error would be costly or difficult to undo. That system, introduced in 2024, was Courier.